**`succeeded` in a Claude API batch says nothing about whether Claude answered**

In Claude API batch processing, `succeeded` is a result type that covers refused requests as well as answered ones. A refusal means that the model declined the request, and the batch doesn't report that as an error. The field that separates the two outcomes is `stop_reason`, which holds `refusal` on a declined request. Read it on every succeeded result, gather the requests that were refused, and send those again.